**Has skipping the image approval step in QuickDesign ever cost anyone real credits, or is it a theoretical worry?**

The QuickDesign skill cites a case from production. A hook segment showing a mom taking a selfie was prepared with a banana edit, meaning an image edit made with Nano Banana. The edit came out in third-person framing: the mom held a phone and the viewer watched her from outside. The user had wanted a true selfie point of view, with the camera as the phone and the mom looking directly at the viewer. Because the edit was auto-chained to Seedance and no approval gate stopped it, about 360 credits were burned on the wrong framing.